Marisol runs a small catering company. Her days mix thirty-second questions, such as when a tasting is booked, with research that takes a week and chores that never finish. She has been texting notes to herself and hoping to get to them later.

Claude Duet, which is in research preview, fits this mix. It is a proactive agent, meaning it doesn't have to wait to be asked before it does something. Marisol messages it the way she would message a trusted coworker, either by typing or by recording a voice message. Everything goes into one ongoing thread, so a quick reply and a weeklong project begin in the same place. Claude Duet handles quick requests, bigger tasks, and ongoing work that it keeps moving while she is away at an event.